The `"stable"` channel of Claude Code follows a version that is typically about one week old, so moving to it from `"latest"` can mean going back to an earlier release. Making that change in `/config` brings up a question with two answers: allow the downgrade, or remain on the version now installed. If you remain, Claude Code records a floor for updates in the `minimumVersion` setting.